**A note to a new teammate about the word "budget" on Claude Platform**

Welcome aboard. You will hear "budget" used for different things here, so this note sorts them out.

When someone working in Claude Managed Agents (beta) says it, they mean a session budget. That is money: US dollars, written in cents, and the platform enforces it as a hard cap on a single session. When someone working with the Messages API says it, they mean a task budget, which counts tokens and is only advisory. The model reads it as guidance and regulates itself within one agentic loop. You cannot attach a session budget to a Messages API call, because the feature is not available there; task budgets are what that API offers.

"The deployment's budget" is still a session budget. A deployment starts sessions, and you can give it this object on create or update:

```json
{
  "budget": {
    "type": "limit",
    "max_list_cost": { "amount": "2000", "currency": "USD" }
  }
}
```

Read `"2000"` as $20 per session. Each session receives its own copy of the cap, so ten runs have ten separate $20 ceilings and the deployment's cumulative spend is not bounded.

Two data-handling facts come with anything built on Managed Agents. Sessions hold state and their transcripts stay until you delete them, and the product is not eligible for zero data retention (ZDR), apart from self-hosted Managed Agents under Legacy ZDR. That status applies to `/v1/agents`, `/v1/sessions` and `/v1/environments`. Managed Agents is also not eligible for HIPAA, with no carve-out for any sub-feature, session budgets included.